Farida, a cloud engineer at an online retailer, has made a storage bucket in her company's own cloud account and wants the company's Claude organization to know about it. She also wonders whether the bucket gets checked the moment she registers it.

The Claude API calls such a registered bucket External Storage. Create External Storage, one of the beta Organization endpoints, registers a bucket in the organization's own cloud account:

```
POST /v1/organizations/external_storage
```

Registration and verification are separate steps. The new entry is saved as `pending_configuration`, and it is verified when it is activated. A successful create call therefore tells Farida that the bucket is recorded, not that it has passed a check. To verify it and make it available, she follows up with:

```
POST /v1/organizations/external_storage/{external_storage_id}/activate
```